Sofia stores transcripts of a real estate agent bot so that brokers can reread them later. Her first design stitches together the small live pieces of each reply and saves the result as the record.

That design leans on the wrong data. On Stream Session Thread Events (`GET /v1/sessions/{session_id}/threads/{thread_id}/stream`), a beta Managed Agents endpoint of the Claude API, the streaming deltas `event_start` and `event_delta` are best-effort. They arrive only when the `event_deltas[]` query parameter is set, and they preview an event while it is being produced. The final event, when it is produced, carries the complete content.

Sofia therefore uses deltas for the live display and writes the final event's content to her transcript store. One exception needs handling: a model request that ends early, by error or interrupt, yields no final event, and its terminal `span.model_request_end` closes the preview.